A 408 Request Timeout, 409 Conflict, 429 Too Many Requests, or 5xx server error from the Claude API qualifies for another attempt in the Anthropic Go SDK, and so does a timeout or a connection error. These conditions make up the SDK's retry list for most methods, `client.Messages.New()` among them, though not for certain create methods, which have a shorter list.